**Self-test: true or false on Resumable Messages**

These statements concern Resumable Messages, the Messages API beta in which a long assistant turn pauses, returns a resumption token, and is finished by a later request that sends the token back.

**1. The feature is part of the standard API, so no special header is involved.**
False. It is in beta, and requests must carry the value `resumption-2026-10-08` in the `anthropic-beta` header.

**2. Beta headers exist to unlock things early.**
True. They let you reach experimental features and new model capabilities that haven't yet become part of the standard API.

**3. You can decode a resumption token to recover the text that Claude produced before the pause.**
False. The token is opaque, and having it doesn't let anyone read the output that it contains. Keep the complete blocks and any incomplete text yourself.

**4. Under zero data retention (ZDR), every pause adds some retention.**
False. The client keeps the token, so pausing adds none under ZDR. The data retention requirements of the model in use continue to apply.

**5. On Amazon Bedrock (bedrock-runtime), Converse and InvokeModel both support resumption.**
False. InvokeModel is the only route there, and Converse is excluded.

**6. Using InvokeModel on bedrock-runtime makes the feature available in AWS GovCloud.**
False. The GovCloud exclusion applies to bedrock-runtime whichever operation you call.